**`@Claude what can you access from this channel?`**

This question, asked in Slack, checks whether Claude Tag has a connection or service that an admin just added:

```
@Claude what can you access from this channel?
```

Send it in a new thread. If the fix worked, Claude's answer lists the connection. An older thread isn't a reliable place to ask, because Claude isn't told about connections added after its session started and won't list them there.